**Q: I've got my MCP servers defined in a JSON file. How do I get Claude Code to load them when I launch it?**

Point the Claude Code CLI flag `--mcp-config` at the file:

```bash
claude --mcp-config ./mcp.json
```

Claude Code loads the MCP servers from that JSON. A file isn't the only accepted form, since the flag also takes JSON strings. It accepts more than one value too: list several files or strings and separate them with spaces, not commas. If you add `-p` on v2.1.221 or later, Claude Code also waits for still-pending servers to connect before the first turn, up to the `MCP_TIMEOUT` startup timeout.